Standup is approaching, and Leila has only just started looking into an overnight rise in errors. She would like everyone to arrive already knowing what her Claude Code investigation has found.

Anthropic described nearly this scenario when it announced artifacts, live and shareable web pages built from a Claude Code session, on June 18, 2026. It reported that debugging was one of the most common use cases in its internal testing. In its typical example, an engineer kicks off an incident investigation before standup. Claude Code works through the logs and publishes an artifact with a timeline, the suspect commits and an error-rate chart. The engineer shares the link from the page header, and the page is republished twice before standup begins, incorporating the latest information. Anthropic says team members and stakeholders then look at the same view with the same context.